**A fallback branch for unrecognized calls**

The developer of a fantasy-football assistant renames a tool in the dispatch code but not in the tool list. Calls under the old name match no branch, so the loop skips them and produces no result.

Anthropic's Python sample loop for async tools, meaning background tool calls on the Claude Messages API with `claude-opus-5-6`, closes its dispatch with a catch-all. A name that it doesn't recognize gets a `tool_result` marked `"status": "failed"`, with content that names the tool:

```python
match call.name:
    # ...a case for each known tool...
    case _:
        first_results.append(
            {
                "type": "tool_result",
                "tool_use_id": call.id,
                "content": f"Unknown tool: {call.name}",
                "status": "failed",
            }
        )
```

`call` is a `tool_use` block from the response, and `first_results` collects the answers for the next `user` message. The unmatched call is answered like any other, and the loop goes on to store the response with its results.